Claude 3D Builds is available in beta on three plans: Pro, Max, and Ultra. It can be used on the web, in the desktop app, and on iOS and Android. Anthropic stated this availability on Dec 21, 2026, when it introduced the feature, in which a user describes an object and Claude designs a 3D model to refine, test, and build.